**Is it safe to leave an approval pending over a weekend?**

The session itself will still be waiting on Monday, because Claude Managed Agents on Amazon Bedrock (beta) sets no deadline for approving a tool call. Its working files are a different matter. If the session's tools run on AgentCore Runtime, the wait can go on longer than the session's container exists, taking the container's files out of reach. The item that never expires is the confirmation request, and the risk of a long delay falls on the container and its contents.